The term background compaction, or async compaction, names a way of scheduling on-demand compaction on the Claude API, currently in beta under `compact-2026-09-04`. On-demand compaction asks Claude for a summary block that stands in for earlier messages. In the background version, that request runs in parallel with the conversation, which carries on using its full history. Once the compaction block is returned, the application swaps it in. Pick this pattern over the regular compaction loop whenever pausing the conversation until the summary is ready is not acceptable.